**Q: Since I'm already forcing my sentiment tool, I figure the prompt doesn't matter and I can send the raw tweet as the message. Right?**

The tool will be called, but basic prompt engineering is still recommended. Forcing a tool with the Claude API's `tool_choice` parameter, as in `{"type": "tool", "name": "print_sentiment_scores"}`, settles which tool must run, and Claude still writes the tool's input. State the task and wrap the tweet in XML tags. In Python:

```python
prompt = f"""
Analyze the sentiment in the following tweet:
<tweet>{query}</tweet>
"""
```

Send `prompt` as the user message content in place of the bare `query`. Note that forced `tool_choice` works on Claude Haiku 5.5, whereas Claude Opus 5.5, Claude Sonnet 5.5 and Claude Fable 5.1 reject it with a 400 error. On those, one option is `auto` plus an explicit instruction naming the tool.